A company's chief financial officer already began the paperwork on an intercompany loan before the board acted. The legal operations manager asks whether the board's approval can cover those earlier steps as well as the signing still to come.

The unanimous written consent template in the `/written-consent` skill (corporate-legal plugin, Anthropic's claude-for-legal repository) includes two standard clauses, one looking forward and one looking back:

```
RESOLVED FURTHER, that the officers of the Company are, and each of them
hereby is, authorized and directed, in the name and on behalf of the Company,
to take all actions and to execute and deliver all documents, instruments,
certificates and agreements as such officers may deem necessary or appropriate
to carry out the intent and purposes of the foregoing resolutions; and

RESOLVED FURTHER, that any actions previously taken by any officer of the
Company in connection with the foregoing are hereby ratified, confirmed and
approved in all respects.
```

The first authorizes and directs officers to carry out the resolutions. The second ratifies what officers previously did in connection with them. Like every output of the plugin, the draft is for attorney review.